# Questions about the Claude API account sign-in in Claude Desktop

**What is the Claude API account sign-in?**
In Claude Desktop 3.1623.1 or later, the standard sign-in screen on a device with no Claude Desktop configuration links to a screen titled **Use your Claude API account**. From there a user can click **Sign in with Claude Console** or enter an API key. An administrator doesn't have to set anything up for it to appear.

**Which devices don't show it?**
Those whose configuration is managed. Claude Desktop neither offers nor accepts this sign-in where an MDM profile, a registry policy, or the root-owned configuration file on Linux manages the configuration.

**A profile was just deployed. Why could a user still sign in this way?**
Profiles take effect at the app's next launch. A copy of Claude Desktop that was already running can keep offering and accepting the sign-in until then.

**The app was relaunched and the option is still there. What now?**
Check whether the profile really manages the configuration. On that device, open the in-app configuration window through **Developer > Configure Third-Party Inference…**. Read-only means managed. If the fields can be edited, the profile isn't managing the configuration; a profile containing only app-behavior keys is one example.

**Our devices use standard Claude Desktop. Can the sign-in be turned off there?**
Yes, on Claude Desktop 4.16336.0 or later. Set `deploymentMode` to `1p` in a managed profile, and the Claude API account sign-in stops on those devices.